Before a budget review, Sofia has to show which Claude tools account for her company's token use, with a readable label for each. Her organization's Claude Enterprise report calls the legacy endpoint `GET /v1/organizations/analytics/usage_report` with a `read:analytics` API key, and adding `group_by[]=product` fills in the `product` field.

Its values include `chat`, `claude_code`, `cowork`, `office_agent`, `claude_in_chrome`, `claude_design`, `claude-tag`, `chat_cowork_unified`, `claude_meetings`, `science` and `cc_security_autopatch`. The value `claude-tag`, spelled with a hyphen, is Claude Tag, the Claude product in Slack. The value `cc_security_autopatch` is work that Claude Security runs for the organization. Her label table also needs two fallbacks: `product` can be null when usage can't be attributed to a known surface, and some unattributed usage is reported as "other". New integrations should use `GET /v1/organizations/analytics/usage`.